Future zero data retention (ZDR) service is what determines how far a platform on Claude Platform goes when it takes a customer out of Enterprise Frontier Safeguards (EFS). A customer headed for ZDR has their requests rerouted and nothing more, while a customer who won't get ZDR also loses a marking on their user profile. That marking is the eligibility mark, and it covers ZDR as well as EFS. Deleting the user profile removes it too.